**Warning staff before their sign-in runs out**

Helen administers an internal assistant for a company whose employees have an Enterprise Admin Console sign-in as well as a login. Her tool shows a banner saying when a person must sign in again, and she wants the time on it to reflect whichever of the two ends first.

The Claude Agent SDK for TypeScript reports this in `credential_expires_at`, a field on result messages. Version 0.3.347 changed the field to also cover an Enterprise Admin Console sign-in. It gives the earlier of that sign-in's end and the login's end.

Helen's developer upgrades to 0.3.347 or newer and feeds the banner from `credential_expires_at` alone, with no comparison of two times in the app. The banner text says "sign-in expires" rather than naming the login, because the time shown may come from either one.